**Zoom OAuth error codes 4700-4741: where to look them up**

An error code between 4700 and 4741 from a Zoom OAuth flow falls within the range that the partner-built Zoom plugin for Claude names as the common OAuth error codes. Details on a specific code are kept in a separate file, `references/oauth-errors.md`, which the plugin calls its complete error reference. Both the range and the pointer to that file come from the "Common Errors" troubleshooting page of the plugin's OAuth skill, published under `partner-built/zoom-plugin` in the GitHub repository `anthropics/knowledge-work-plugins`.